**My app answers questions about recent tech news from the model's own knowledge. The priciest Claude models must be the most up to date, yes?**

Price is a poor guide here. The figure to check is the reliable knowledge cutoff, the date through which a model's knowledge is most extensive and reliable.

- **October 2026:** Claude Opus 5.6 and Claude Sonnet 5.6
- **June 2026:** Claude Mythos 5.1, Claude Fable 5.2 and Claude Haiku 5.5

Claude Mythos 5.1 ($10 input / $50 output per million tokens, verified organizations only) and Claude Fable 5.2 ($8 / $40) cost the most of these five, yet Claude Opus 5.6 ($4 / $20) and Claude Sonnet 5.6 ($2 / $10) have a reliable knowledge cutoff four months later.